**Set a region prefix for Claude Code on Bedrock, now getting 400s. Shouldn't it pick another profile if that prefix isn't enabled?**

Only when it can see your profiles. Falling back to another matching profile depends on Claude Code being able to list the inference profiles in your Amazon Bedrock account.

When profile discovery is unavailable, Claude Code applies the preferred prefix without checking availability. If your account has no inference profiles enabled with that prefix, requests fail with a 400 error. The same holds whether the prefix came from `ANTHROPIC_BEDROCK_REGION_PREFIX` or was derived from your AWS region, so check that the prefix in use is one your account has enabled.